Hana builds an internal dashboard and notices a mismatch. A Claude Code session made dozens of calls to her team's cloud storage, but her chart of credential swaps shows just one entry for it. She suspects a bug in her importer.

Her importer is probably fine. The Compliance API (`GET /v1/compliance/activities`) records one `ccr_agent_proxy_anthropic_oidc_token_exchanged` event per exchange call, meaning each time the Claude Code agent proxy actually trades an identity token for short-lived cloud credentials. The proxy keeps an exchanged-credential cache, and a request served from that cache does not exchange again, so it produces no such event.

Hana should label her chart as a count of exchanges, not of requests. For per-request detail about the traffic those credentials were injected into, she needs the agent proxy network events instead.